**Q: The API disabled our telemetry destination. I figured the next `terraform apply` would switch it back on. Won't it?**

No. In the Anthropic Terraform provider, `state` on `anthropic_telemetry_destination` is read-only. It reports whether the destination receives deliveries, and Terraform does not change it. To enable a destination again after the API has disabled it, use the Console or the API.

There is one route through Terraform, and it carries a risk. Running `terraform apply -replace` on the resource also leaves you with an enabled destination. The replacement deletes the old destination first, however, so if the API refuses the new one, export stops.